**Q: The SDK freezes the tab while it waits for my reviewer to answer, doesn't it?** *We pause for human sign-off in Claude's browser toolset, and answers sometimes take a minute or two.*

Don't count on that. In the browser toolset class (beta, in the Python and TypeScript SDKs), `confirm` is the callable that the SDK invokes before a call runs, returning true to run it or false to refuse it. An approval given there covers the page as the last state report showed it, meaning the most recently reported browser state. The page can change before the approved call runs. Your reviewer's yes therefore applies to the page as last reported, which may differ from the page that the call finally acts on.